**Q: I'm new to Tines and I can't code. A colleague said there's a mode where I can describe how I want data reshaped in ordinary words. Is that real?**

Your colleague is right. The feature is Automatic Transform Mode, one of three Claude-powered features in the Tines workflow automation platform. According to Anthropic's case study on Tines, Claude Haiku powers it to perform complex data transformations without code, and users compose sophisticated data manipulations through natural language. The case study says this eliminates the dependency on engineering resources for complex data manipulation. The other two Claude-powered features in Tines, Workbench and Agents, run on Claude Sonnet instead.